When a company has several Claude organizations under one parent, a single key can fetch members' personal plugin files from any of them that has Plugins API access. The Plugins API is for Claude Enterprise organizations only. Each download request passes `organization_id` to select the organization. The key must be bound to the parent organization and carry either `read:org_audit` or `read:compliance_org_data`.